An operations engineer at a training company runs a nightly script that fetches Zoom meeting details and then their recordings. When a token lacks recording access, the whole run crashes and even the meeting details are lost. The Zoom plugin's authorization-patterns reference, in Anthropic's knowledge-work-plugins repository, recommends graceful degradation for chained Zoom API calls in a developer's own backend: skip optional steps rather than fail entirely.

Its example marks each operation with a `required` flag and the scopes (token permissions) it needs:

```javascript
{
  name: 'getRecordings',
  required: false, // Optional - won't fail chain
  requiredScopes: ['recording:read'],
  execute: async (token, prev) => {
    const meeting = prev.find(r => r.name === 'getMeeting').data;
    return getRecordings(meeting.uuid, token);
  }
}
```

When scopes are missing, an optional operation is recorded as `skipped: true` with reason `'insufficient_permissions'`, while a required one still throws an error.